The branch underneath a pull request has no say over how Claude's pull request review crew is configured. In the `pr-review-crew` quickstart of anthropics/claude-quickstarts, `crew.toml`, rules files and protected paths come from the default branch in every case. The diff is a different matter: when a pull request goes into another branch, the crew compares it with that branch, so only the pull request's own change is under review. The crew's CI documentation calls such a pull request a stacked pull request.